**Q: How should I word what my MCP App sends to Claude? I was thinking of a short trigger like "plan_dinners", since only Claude needs to understand it.**

The user needs to understand it too. Claude acts on a message from an MCP App only with the user's agreement, so write the text you pass to `app.sendMessage` as a request that the user can read and agree to. Also put everything Claude needs in the message itself. For a shopping list app, "Plan three dinners from this shopping list: milk, eggs, rice, and spinach." does both jobs: a person can tell what is being asked, and the list items travel with the request. A bare trigger like "plan_dinners" gives the user little to evaluate and leaves out the list.